A review is easier to verify when every finding can be traced and every gap is visible. To get that from Claude on an NDA, the prompt should request, per playbook position, a quotation with section number, a verdict on whether the position is met, and risk rated high, medium, or low. Deviations get fallback wording and a plain-English line for the deal team. Unaddressed positions get "no clause found" with the sections read. The review opens with sign as is, sign with changes, or escalate, lists matters for a lawyer's decision, and closes with sources and assumptions.